Users and groups are the subject of seven tools in a single Claude marketplace listing. Four names concern users: `Get_user`, `find_users_by_attribute`, `list_users` and `get_user_last_location`. Two concern groups, `list_groups` and `get_group`, and `list_group_users` mentions both. The plugin that lists them is Natoma, whose marketplace entry describes connecting Claude to internal tools, enterprise apps and data.